**Is there something in Anthropic's financial-services repo for finding new stocks to look at?**

Yes. The equity-research vertical plugin in the GitHub repository anthropics/financial-services includes a slash command, `/screen`, defined in `plugins/vertical-plugins/equity-research/commands/screen.md`. Its description reads "Run a stock screen or generate investment ideas." Vertical plugins in that repository bundle skills, slash commands and data connectors by financial-services vertical, and they can be installed on their own.

The repository's README adds a warning that covers this command's output: nothing in the repository constitutes investment, legal, tax or accounting advice. Its agents draft analyst work product for review by a qualified professional and do not make investment recommendations, and you are responsible for verifying outputs.